**Raw JSON schema cleanup for Claude structured outputs**

Preparing a raw JSON schema (a plain JSON schema sent so that Claude's response follows it) takes three steps:

1. Give every object `additionalProperties` with the value `false`.
2. Delete unsupported features, since the Claude API answers them with a 400 error.
3. Drop keywords that JSON Schema doesn't define, OpenAPI's `nullable` being one.

After that, the schema is ready for `output_config.format`.

```json
{
  "type": "object",
  "properties": {"email": {"type": "string"}},
  "required": ["email"],
  "additionalProperties": false
}
```